**Worked example: planning a customer event with Claude Meetings**

Anthropic's November 12, 2026 announcement of Claude Meetings, the beta product that adds Claude to video calls, walks through a team planning a customer event. The steps show how the main behaviors fit together.

1. **Starting a doc.** Someone says, "Claude, start a doc for this plan." Claude writes up what the team has said so far, and teammates on the invite edit the plan while the talk continues. Claude is also writing the notes and action items, so nobody else needs to.

2. **Asking about the budget.** A teammate asks what last year's event cost. Questions can be spoken or typed in chat, and Claude answers in writing by default. Here it asks for that person's approval to look the figure up, posts it in the meeting chat and compares it to the current plan. Everyone on the call can see an answer posted there.

3. **The permission rule behind that step.** Claude uses a person's connected tools only with that person's permission. It asks the first time, and a yes carries forward. Spoken requests are handled differently for now: Claude asks each time, to confirm who is speaking.

4. **Scheduling.** When timelines come up, someone asks Claude to put the schedule on a whiteboard, and the team works on it alongside the doc.

5. **Afterward.** Anyone who was part of the meeting can return to it later and ask Claude about it, or add Claude to the next one from their calendar in claude.ai.